The pull-request bot at a bike-rental company was posting the full instructions of its support agent under every infrastructure change. A developer marked the value as sensitive, watched it vanish from the comments, and assumed that the text now existed only in the repository and on Claude Platform.

One more copy remains. With the Anthropic Terraform provider, which is in beta, Terraform stores everything that you configure in plain text in its state, the record it keeps of the resources it manages. Plan output shows the same values, and that includes plans copied into pull-request comments and CI logs. Marking a value as sensitive hides it from plan output only, so the instructions are still readable in state.

Write-only arguments work differently. Vault credential secrets, such as `token_wo`, and a deployment's GitHub repository token go to the API, and Terraform never stores them in state or plans.